A freelance translator had been using the Claude apps for drafting, but she kept wishing Claude could look things up in depth and see the emails and files she already worked with. A colleague asked when that had become possible. The answer is April 15, 2025, when Anthropic published the post "Claude takes research to new places." It introduced two capabilities for the Claude apps. The first was Research, which lets Claude search in depth to answer a question. The second was a Google Workspace integration, which connects a user's email, calendar and documents to Claude. Anthropic described the pair as making Claude a more informed and capable collaborator, and presented them together in that single announcement.